**Which issuer URL goes where in a client registration**

Two issuer URLs are easy to confuse when an authorization server requires a client for a self-hosted Claude Managed Agents deployment's workload authorization grants (the JWTs it trades for tokens). The deployment's issuer URL can't serve as the client ID. The authorization server's issuer URL is the `aud` of the client's assertion, which has an `exp` set 150 seconds past `iat` and a `jti` that is good for one use. Restricted to the JWT bearer grant type, the client is registered under the deployment's key set with `private_key_jwt`.